**How the Zoom Phone skill records where its material came from**

The Zoom plugin is a partner-built Claude plugin in the GitHub repository anthropics/knowledge-work-plugins, meant for planning, building and debugging Zoom integrations. Its Zoom Phone skill includes a file titled "Zoom Phone Source Map", stored at `partner-built/zoom-plugin/skills/phone/references/source-map.md`. The file records which Zoom documentation the skill drew on and where each topic ended up.

The material came from a crawl, meaning an automated collection of web pages, of Zoom's developer documentation at `https://developers.zoom.us/docs/phone/`. The crawl ran with depth `10` and concurrency `10`, and Android was excluded.

Twelve pages are listed as processed. Four deal with beginning and connecting an app: `start.md`, `create-app.md`, `first-app.md` and `integrate-with-zoom-phone.md`. Calls and messages account for another four: `call-data.md`, `call-handling.md`, `outbound-call.md` and `outbound-sms.md`. Smart Embed has both a page and a guide, `smart-embed.md` and `smart-embed-guide.md`. The remaining pair, `migrate.md` and `webhook-migrate.md`, concerns migration.

The skill's own documents are organized under five topics rather than as twelve copies of those pages. App setup and OAuth are assigned to the skill's `SKILL.md` together with `environment-variables.md`. The Smart Embed lifecycle and its events are split between an example, `examples/smart-embed-postmessage-bridge.md`, and a reference, `references/smart-embed-event-contract.md`. The admin API for call handling is covered in `references/call-handling-patterns.md`, while the timeline for API and webhook migration appears in `references/deprecations-and-migrations.md`. Validation of the CRM sample has its own document, `references/crm-sample-validation.md`.